In unified Claude, the Claude Enterprise experience joining chat and Cowork, an employee who can't create a scheduled task sends the helpdesk to the Scheduled tasks setting. One who can't reach their computer from the web or a phone may have a device that Require Trusted Devices wants verified, and the other setting to examine is Remote control. For either complaint, the helpdesk looks at both the member's role and the organization-wide setting.